People who hold the Billing permission in a Claude Enterprise organization are emailed as a team spends its shared monthly amount. The admin home page also shows a notice about the group, with a "View group" link to the group's row; once the matter is handled, the notice can be dismissed. Four usage levels trigger both alerts: 50%, 75%, 95%, and 100% of the pooled group budget, which is a beta feature.